**Q: What does my Zoom App actually gain once a participant goes through with authorizing it?**

The participant moves into the Authorized state, the last of the three authorization states in Zoom Apps guest mode. The Guest Mode example in the Zoom plugin of Anthropic's knowledge-work-plugins repository lists two gains for users who have authorized your app: `getUserContext`, the Zoom Apps SDK call that describes the current participant, returns full user data, and all APIs can be used. For comparison, an Authenticated user (a Zoom user who hasn't authorized the app) yields only name and role with read-only context, and an Unauthenticated guest yields minimal data with no user ID and very limited API use.